Claude Fable 5.2 and Claude Mythos 5.2 have identical Claude API prices, quoted in USD per million tokens (MTok). Base input costs $8 / MTok and output costs $40 / MTok. Writing a prompt prefix to the 5-minute prompt cache costs $10 / MTok, and writing to the 1-hour cache costs $16 / MTok. Cache hits and refreshes, which are reads of a cached prefix, cost $0.20 / MTok. Claude Mythos 5.2 has limited availability.